When a safety classifier refuses a request, the API can hand that request to a different model, and no other event causes the handoff. Two things have to be present on the `beta/messages/create` call: a beta header (`server-side-fallback-2026-07-01`) and a `fallbacks` field. A developer who turns on the beta but forgets the field sees no change in behavior. This capability is called server-side fallback, and it has beta status both on Claude Models on Google Cloud (Anthropic managed) and on the Claude API.